**Invalid values in managed `sandbox` settings**

Managed `sandbox` settings in Claude Code are no longer ignored when they hold an invalid value. Such a value can restrict commands or stop startup. The notes for Claude Code 2.1.345 (December 10, 2026) listed this as a breaking change that had been in effect since 2.1.283. To find the bad values, run the command below, which lists most of them but not all:

```
claude doctor
```